**Q: A colleague told me that the team with the Claude-generated docs sites, the one from the Code with Claude multi-agent session, saw signups double. Did I hear that right?**

Yes, that matches the claim. The description of the Code with Claude session "Designing multi-agent systems: when to split, when to sandbox, what to ship" puts it in four words: "Signups doubled since shipping." What shipped is the feature that lets a user connect a GitHub repo or paste a URL and receive a fully branded documentation site generated by Claude, using a multi-agent architecture. The doubling is the session description's own figure, and it refers to the period from that feature's release up to when the description was written.